"Why is another customer's `draft.csv` in my job's folder?" asks an engineer at a payroll-spreadsheet tool. Her agent's jobs start from incoming notifications, and she assumed each one got its own clean space.

Her code follows Anthropic's sample webhook handler for self-hosted workers in Claude Managed Agents (beta), which gives sessions no isolation from each other. Every work item it claims runs in a single process, and items from separate webhook deliveries run at the same time. All of those sessions see one filesystem, `/workspace` and `/mnt/memory` included.

For a fresh filesystem, resource limits or per-session network controls, the sandbox-per-session pattern fits: a poller launches a new sandbox for each claimed session. Sessions that attach the same memory store are a specific case to watch, because under the shared-process handler they need to be isolated.